`capability_access_all_ga` is one of two blanket capability-access modes described in the Anthropic Terraform provider's `anthropic_rbac_role_permissions` documentation; the provider is in public beta. The other mode, `capability_access_all`, grants every product-feature entitlement except `inference_hooks_inspection`. Of those entitlements, `capability_access_all_ga` grants the subset for stable features, as that subset stands at permission-check time. Model-access entitlements are not granted by it.